Claude for Financial Services can extract financial data from PDFs and other documents and place it in structured Excel formats. Typical inputs are CIMs (confidential information memorandums), PIBs (public information books) and data packs. Users should keep in mind that large files or numerous documents may exceed Claude's input limit.